`"name": "bash"` is not what activates the Claude API's built-in bash tool. When that name is attached to a custom definition with its own description and `input_schema`, the result is a user-defined tool like any other, and none of the built-in bash behavior comes with it. The built-in behavior belongs to the Anthropic-defined type `bash_20250124`, so the correct declaration includes that `type` and omits any schema:

```json
{"type": "bash_20250124", "name": "bash"}
```